**Spara and agent-led growth**

Spara is a product for go-to-market teams that appears among the plugins in the Claude Marketplace, at claude.com/marketplace/plugins/spara. Go-to-market is abbreviated GTM, and the listing uses the short form in its tagline: "Build the agents that run your GTM." Below the tagline is an "Add to Claude" option.

The phrase Spara uses for its own category is agent-led growth, and it calls itself "the platform for agent-led growth." The idea, as Spara presents it, is a division of labor. AI agents are put to work across the full sales cycle, and the sales reps keep their attention on the deals that need them. Spara claims that GTM teams working this way win more revenue, and it says those teams range from high-growth startups to the Fortune 500.

In Spara's account, the agents speak with buyers directly. The listing names four channels for those conversations: chat, phone, email, and text.

It also names five jobs that the agents perform:

1. Engaging and qualifying every website visitor.
2. Running interactive AI product demos.
3. Reactivating dormant leads.
4. Following up after events.
5. Handling customer onboarding.

Each of these capabilities is Spara's own description of its product, as published on its Claude Marketplace listing.